If your application sends user profile IDs while calling Claude on Amazon Bedrock or on Claude Models on Google Cloud (Google managed), Anthropic's linked cloud accounts are meant for that case. What gets linked depends on the platform. A team on Amazon Bedrock proves that it administers the AWS account and links that to its Anthropic organization. A team on the Google managed platform does the same with its Google Cloud project.